To explain how a private equity target's annual recurring revenue (ARR) moved from a beginning figure to an ending figure, four movements are placed between the two: New, Expansion, Contraction and Churn, in that order. ARR under contract and revenue actually recognized must also be kept distinct in the analysis. The first practice is called the ARR bridge, and both are instructions to Claude in the `unit-economics` skill, which Anthropic publishes in the private-equity plugin of its anthropics/financial-services GitHub repository.